Mei has just been approved to help police the Model Context Protocol (MCP) community spaces. On her second day a user keeps posting abuse, and she is unsure whether she can act herself or must wait for someone senior.

As a Community Moderator, she can act. SEP-2148, the MCP Contributor Ladder (created 2026-01-15, status Final), grants the role moderation rights on the community platforms, Discord and GitHub Discussions, along with access to moderation tools and private moderation channels. Moderators have authority to issue warnings, mute users, or temporarily ban users for Code of Conduct violations, and they are listed in the community moderator roster. Mei can warn, mute or temporarily ban this user, then document the action. A serious or complex incident gets escalated to Core Maintainers. SEP-2148 records the design as accepted and does not reflect later changes.